A genealogy research agent lets Claude call tools over many turns, and its original author enabled a setting for compacting those long sessions from the client side. A new maintainer is listing what to examine before upgrading the `anthropic` Python SDK from 0.x to 1.x and does not know what that setting is called in code.

The string is `compaction_control`. It marks client-side tool-runner compaction, that is, compaction configured on the SDK's tool runner in the application's own process. It is one of the signals reviewed in this upgrade:

```bash
rg -n -F "compaction_control" src/ tests/
```

Each hit is recorded on the checklist and classified as an SDK call site, a test, a docs or notebook snippet, or an unrelated use of the name. The SDK repository's migration guide is the authoritative list of what changed in 1.x.